`ant auth logout --all` revokes the `ant` CLI's tokens on the server and removes every profile and credential. After Claude Platform Admin API work, run it when the profile you signed in under is your only one, so that it doesn't stay active. With another profile available, switch back to the one that was active before instead, for example with `ant profile activate default` if it was `default`. The environment is a separate cleanup: close the admin shell, or unset `ANTHROPIC_AUTH_TOKEN` and set `ANTHROPIC_API_KEY` again if you use it.